A data analyst, Gideon, is loading months of agent activity into a reporting database. His first attempt captured only 20 records, and he is sure there are far more.

He was reading a single page from List Deployment Runs (`GET /v1/deployment_runs`), the Claude API's Managed Agents beta endpoint that needs no request body and is called with `anthropic-beta: managed-agents-2026-04-01`. A successful (200) response is a JSON object with two top-level fields: `data`, an array of deployment run objects, and `next_page`, an opaque pagination cursor.

To collect everything, Gideon stores the items in `data`, then sends the `next_page` value back as the `page` query parameter and repeats until `next_page` is null, which means no more results. Invalid or expired cursors return 400. Raising `limit` from its default of 20, up to the maximum of 1000, reduces the number of requests.